**Q: Checking my understanding: `alt=media` on an old Google Drive revision only downloads content for binary files?**

Yes. The Google Drive API v3 reference in the google-drive-api skill (Anthropic's claude-tag-plugins repository) says `GET /files/{fileId}/revisions/{revisionId}` returns a revision's metadata, and adding `?alt=media` downloads that revision's content for binary files only.

The same path supports two other operations. `DELETE` removes a non-head revision. `PATCH` either pins the revision with the first body below or publishes it with the second, and publishing applies to Workspace files:

```json
{"keepForever": true}
{"published": true}
```

To see which revisions a file has, list them with `GET /files/{fileId}/revisions`.